Thinking off is a tradeoff lever for latency on the Claude API, meaning it exchanges capability for seconds, and it makes the steepest capability trade of all the latency levers. The setting removes the thinking tokens, so the task usually finishes sooner. The price can be a large share of quality. Only some Claude models accept the setting, at some effort levels, and like every latency lever it has to pass the application's eval, the test set that measures answer quality.